Tenants of a shared data-analytics product fill in a form titled "What should the finished report look like?", and the backend pastes their answer unedited into the goal it gives the agent. A colleague asks whether a tenant could talk the system into running commands.

They could get a call allowed. The product uses Claude Managed Agents with the `auto` permission policy, where the server evaluates each tool call. The server reads text in a `user.message` event, or in the description of a `user.define_outcome` event, as the developer's intent. Untrusted end-user input relayed in either one is read that way too.

Tools that a tenant should not run without review need `always_ask`, which pauses until the client sends a `user.tool_confirmation` event:

```json
{
  "type": "agent_toolset_20260401",
  "default_config": { "permission_policy": { "type": "auto" } },
  "configs": [
    { "name": "bash", "permission_policy": { "type": "always_ask" } },
    { "name": "write", "permission_policy": { "type": "always_ask" } },
    { "name": "web_fetch", "enabled": false },
    { "name": "web_search", "enabled": false }
  ]
}
```